MCP, the Model Context Protocol, handles connectivity in Anthropic's division of labor from its December 2025 article on skills and MCP servers. Connectivity there means secure, standardized access to external systems such as GitHub, Salesforce, Notion or a company's own internal APIs. Skills handle expertise, which Anthropic defines as the domain knowledge and workflow logic that turn raw tool access into reliable outcomes. A skill knows when to query a CRM, what to look for in the results, how to format the output and which edge cases require different handling.